The first full measurement of a university's admissions assistant has finished. The developer running the project wants to know which numbers to keep, and how to price the next round of test runs more accurately than the rough guess she got at the start.

After the baseline run, the skill in Anthropic's single-agent-loop-kit has Claude record these in `PLAN.md`: tasks complete, latency, tokens and model calls per task, the noise band, and the tokens the run used next to the estimate given earlier. The noise band is how far the score moved between reps. From then on, every run is estimated from the baseline:

```bash
estimate.py <flow dir> baseline --reps <r>
```

Here the flow dir is the eval's results folder. This estimate covers every task, so it is far closer than the earlier one, which came from the two-task probe run.